Before merging a teammate's changes to a video player, Vikram Mahmoud sees that bugs have been detected in the proposed code on GitHub. He is short on time and asks whether a tool could work through those bugs and repair them for him.

The Sentry plugin for Claude Code contains a skill named `sentry-code-review`. According to the plugin's listing in the Claude plugin marketplace, this skill "automatically analyzes and fixes detected bugs in GitHub Pull Requests." A Pull Request is GitHub's way of proposing changes for review before they are merged, and that is where Vikram's bugs sit.

By the listing's account, the skill does both steps, analysis and repair, on bugs that have been detected. It is one of the Sentry plugin's skill capabilities and sits alongside the `/seer` and `/getIssues` commands.